**Why Zoom live transcription did not start on Windows**

Three failures are handled by name in the Zoom plugin's Windows Meeting SDK captions guide (anthropics/knowledge-work-plugins). When the caller needs to be host or the feature is disabled, the code is `SDKERR_NO_PERMISSION`. A meeting in which the feature is not available gives `SDKERR_WRONG_USAGE`, and a service that fails to start gives `SDKERR_SERVICE_FAILED`. If transcription did start, the code is `SDKERR_SUCCESS`. Each is an `SDKError` returned by `StartLiveTranscription()` on the `IClosedCaptionController` pointer `g_captionController`.

```cpp
SDKError err = g_captionController->StartLiveTranscription();
if (err != SDKERR_SUCCESS) {
    std::cerr << "Failed to start transcription: " << err << std::endl;
}
```